**My IDE can't resolve `com.anthropic.errors.AuthenticationException` or `com.anthropic.errors.EnforcedSpendLimitReachedException`. What are the real names in the Claude API Java SDK?**

The first has the wrong name and the second has the wrong package. A 401 is `UnauthorizedException` in Java. The status classes in `com.anthropic.errors` are:

| Status | Class |
| --- | --- |
| 400 | `BadRequestException` |
| 401 | `UnauthorizedException` |
| 403 | `PermissionDeniedException` |
| 404 | `NotFoundException` |
| 409 | `ConflictException` |
| 413 | `ContentTooLargeException` |
| 422 | `UnprocessableEntityException` |
| 429 | `RateLimitException` |
| 504 | `GatewayTimeoutException` |
| 529 | `OverloadedException` |
| Every 5xx | `InternalServerException` |

An error code, which names one cause of an error, gets a class of its own, and the spend-cap one lives elsewhere: `com.anthropic.models.EnforcedSpendLimitReachedException`. Catch narrower classes first, since `InternalServerException` also covers 504 and 529.